# Decision guide: where should a Claude Sonnet 5 code reviewer filter its findings?

An automated code review involves finding possible bugs and then filtering them by confidence or importance. With Claude Sonnet 5, the prompt should make clear which of these jobs the model has. The choice depends on how your harness, the pipeline around the model, is built.

**Your harness has a later stage that verifies, deduplicates, or ranks findings.** Tell Claude Sonnet 5 explicitly that at the finding stage it is responsible for coverage and is not there to filter. Ask it to report uncertain and low-severity issues as well, each with a confidence level and an estimated severity that the later stage can rank by.

**Your harness has no later stage, but you want broad coverage.** The recommended coverage prompt, which opens with "Report every issue you find, including ones you are uncertain about or consider low-severity," says that a separate verification step will do the filtering. It remains usable when no such step exists. Taking confidence filtering out of the finding step often helps, though, so a real second stage is worth considering.

**You want one pass in which the model filters for itself.** Spell out the reporting threshold. A qualitative word such as "important" leaves the bar vague, so name the kinds of consequence that qualify and the kinds of nit that do not:

```text
report any bugs that could cause incorrect behavior, a test failure, or a misleading result; only omit nits like pure style or naming preferences.
```

| Harness shape | What to tell Claude Sonnet 5 |
|---|---|
| Separate verification, deduplication, or ranking stage | The finding stage is for coverage |
| No second stage, coverage wanted | The coverage prompt as written |
| Single pass, self-filtered | A concrete threshold |